On her wide monitor, Amara watched a list of Claude Code jobs and wanted to know what each was doing in plain words. Her early experience had been rows showing raw tool calls or a bare progress count, which sent her into the transcripts for context.

The list is agent view (`claude agents`, in research preview), where every background session has a row with a summary. Claude Code v2.1.205 changed those summaries to show the session's own one-line report, truncated at 64 columns, instead of a raw tool invocation or a `done/total` count. Rows grouped by directory also began opening with a colored state word.

The 64-column cut left much of Amara's screen empty. In v2.1.206, summaries began filling the row's remaining width and truncating only at the terminal's right edge, so her wide terminal window showed more of each report.